Passing a video element to a screen-sharing method of the Zoom Video SDK for Web runs into a type mismatch in TypeScript, because the SDK's types ask for a canvas regardless of which element is really used. Developers get around this with a double cast, first to `unknown` and then to the declared type, `HTMLCanvasElement`:

```typescript
await stream.startShareView(video as unknown as HTMLCanvasElement, userId);
```